**Q: A wrapper script of mine defines subagents with `--agents`. It used to start fine, and now Claude Code quits immediately with "Invalid --agents configuration". Why the change?**

The value you pass to `--agents` is invalid, and newer versions refuse to launch with it. Before v2.1.242, Claude Code started the session anyway. Now `claude` exits with code 1 and prints:

```text
Error: Invalid --agents configuration:
<what failed>
```

The lines after the first tell you what failed. Fix each listed problem and run the command again.

A few cases avoid this error. `--safe-mode` or `CLAUDE_CODE_SAFE_MODE` makes Claude Code ignore `--agents` entirely, and with `--resume` or `--continue` an inline JSON value isn't checked, although a value read from a file is checked on every launch.